**Code review: where do the cursor update and the save belong?**

*My Claude Compliance API poller assigns `cursor = page.first_id` unconditionally and saves it inside the loop. A reviewer flagged both lines. Justified?*

Both flags are right. A catch-up loop, which fetches Activity Feed activities recorded since your last poll, takes this shape:

```text
cursor = stored_cursor
loop:
  page = GET /v1/compliance/activities?before_id={cursor}&limit=5000
  store(page.data)
  if page.first_id is not null:
    cursor = page.first_id
  if not page.has_more: break
persist(cursor)
```

The cursor advances only when `first_id` is not null, so a null never replaces a good value. `has_more` decides when to stop, and `persist(cursor)` sits outside the loop, running once iteration has ended. Each page's data is stored before the cursor moves.